**Q: Honestly curious: can one bad pull request make the whole merge queue look broken? It seems like it could, but I haven't seen it spelled out.**

It can, and the example merge-queue reference in Anthropic's On-Call Kit (anthropics/oncall-kit, with fictional content) makes it the second of its first checks: "Is the head stuck?" The head is the PR at the front of the queue. Because the queue processes PRs in order, a single unmergeable PR in that position looks like a systemic stall. The check has two parts: look at the head PR's own status, and look at how long it has held the head position.